# Design note: which configuration failures stop Claude Code, and which leave a gap

Configuration failures in Claude Code either block work or let it proceed with something missing. Managed settings here means policy deployed by an organization.

**Failures that block.** When a deployed managed source exists but is unreadable, and no other admin source provides a policy, Claude Code declines to operate without the policy it may contain. The block reaches past startup: sign-in flows, API requests from sessions already underway, and the `claude gateway` server are refused with a form of the `Unable to read managed policy settings.` line that mentions `allowedProviders`. Unparseable managed settings also end in an exit, under a separate message identifying the failed source.

**Failures that leave a gap.**

- *Read denied by the operating system.* With a root-only file, for example, the session starts and that file's policies are absent.
- *Unloadable managed hook.* A `-p` run prints `Managed settings contain invalid entries, including PreToolUse/PermissionRequest hooks that are NOT loaded; fix or remove each entry:` to stderr, and the affected hook doesn't run. A line that marks a `hooks` field as ignored means all hooks from that managed source are off.
- *Broken telemetry helper.* If the `otelHeadersHelper` script fails or its output misses the requirements, the terminal shows `otelHeadersHelper failed; telemetry is not being exported.` once per interactive session. The backend receives nothing from that session for as long as the failures continue.

A running session is therefore no proof that every managed policy, managed hook, or telemetry export is active.